The Meeting SDK Bot (Linux) guide is a document in the Zoom plugin, a partner-built Claude plugin kept in the GitHub repository anthropics/knowledge-work-plugins. It sits under the plugin's `meeting-sdk` skill, at `partner-built/zoom-plugin/skills/meeting-sdk/linux/meeting-sdk-bot.md`. The guide explains how to build resilient bots that use the Zoom Meeting SDK to join Zoom meetings as visible participants.